**`agent.query` and `agent.tool_execution` in session reconstruction**

`agent.query` spans are the backbone for reconstructing an Office agents session on a Claude.ai deployment that exports to a custom OpenTelemetry collector. After filtering spans by `user.email` (or `user.account_uuid`) and `session.id`, order them by start timestamp. Each one is a user turn, with `user.message` as the prompt and `document.url` as the file being worked on. The `agent.tool_execution` spans beneath a turn, ordered by timestamp, are the actions taken: `tool.input` is what was attempted, `tool.output` is the result, and `tool.accept_decision` records whether the user explicitly approved.